Elena's parser treats a switched-off key setting as empty and discards it, yet her test response for a customer of Claude on Google Cloud's Agent Platform still mentions a key ID.

That is expected from the Claude API's Get Google-Managed Data Controls endpoint, `GET /v1/user_profiles/{user_profile_id}/providers/google/data_controls` (beta; send `google-managed-data-controls-2026-09-01` in `anthropic-beta`). A disabled control still lists what regions have retired, as this part of an example 200 response shows:

```json
{
  "cmek": {
    "retired_keys": [
      {
        "expires_at": "2026-09-29T09:14:03Z",
        "external_key_id": "ekey_01SDCCSbTxrXDpWc1phhtcfK",
        "region": "us"
      }
    ],
    "type": "disabled"
  },
  "storage": {
    "retired_buckets": [],
    "type": "disabled"
  }
}
```

The customer-managed encryption key control, `cmek`, is `disabled` but has a `retired_keys` entry with `expires_at`, `external_key_id` (`ekey_...`) and `region`. The customer-owned storage control, `storage`, is also `disabled` and has `retired_buckets`, which can be empty. Elena's parser should read both arrays for disabled controls.